**MCP connector support outside the Claude 4 series**

The MCP connector of Claude Managed Agents (beta) connects agents to Model Context Protocol (MCP) servers. Apart from its supported Claude 4-series models, it works with these fourteen:

- Opus: `claude-opus-5-6`, `claude-opus-5-5`, `claude-opus-5`
- Sonnet: `claude-sonnet-5-6`, `claude-sonnet-5-5`, `claude-sonnet-5`
- Haiku: `claude-haiku-5-5`
- Fable: `claude-fable-5-2`, `claude-fable-5-1`, `claude-fable-5`
- Mythos: `claude-mythos-5-2`, `claude-mythos-5-1`, `claude-mythos-5`, `claude-mythos-preview`